**Expiry and compaction as reasons to avoid message threads**

Before putting an async tool workload on a message thread in the Claude Messages API, ask two questions. Would most late results show up after the short-lived thread has expired? Each of those requests returns a 404 error. Is a call still running at a `compaction` block? Starting a thread at such a block has its own problem, because a late result there is expected to fail with `thread_not_found`, also a 404. A yes to either question means sending the conversation without `thread`.